**How can I prove to myself that the MCP Inspector really stays quiet about Events on a legacy connection?**

Use the composable test servers in the Inspector repository. `test-servers/configs/events-legacy-http.json` is a legacy server that non-conformantly advertises the Events extension (`io.modelcontextprotocol/events`), which exists only on the modern era, MCP revision 2026-07-28. With the test servers built, start it from the repo root:

```bash
node test-servers/build/server-composable.js --config test-servers/configs/events-legacy-http.json
```

Add the URL printed on stderr with Protocol Era `legacy`, then call the `get_event_stats` tool. It reports `legacyRequests: 0`, confirming that the Inspector sent no events requests. To see Events working, run `test-servers/configs/events-modern-http.json` instead and connect on the modern era.